`programs.efs.status` on a user profile (`Programs.Efs.Status` in C# and Go) tells a platform how to act on a customer's Enterprise Frontier Safeguards (EFS) onboarding. The value `pending` means Anthropic has not decided, so the platform keeps that customer's requests out of the workspace with EFS on and checks again later. The value `active` means approved. Even then, the platform proceeds only after the `storage` and `human_review_exemption` features are `active` too.